**Q: Odd one: even my token count call fails with a 400 after changing from Claude Sonnet 5 to `claude-opus-5-6`. It names a specific tool to use. Why?**

Claude Opus 5.6 doesn't support forced tool use, and the token counting endpoint rejects it too. The `tool_choice` types `any` and `tool` both return a 400 error:

```text
tool_choice: type "tool" and "any" are not supported for this model.
```

The field is called `toolChoice` in Java and PHP, and `ToolChoice` in C# and Go. This is a breaking change when you migrate from Claude Opus 5, 4.8, 4.7, 4.6, 4.5, 4.1, or Claude Sonnet 5. Change the type to `auto`, pair it with strict tool use or structured outputs, and say in the prompt when the tool applies.